**Prompting the agent to retry lost memory edits**

Question: My plan was to add "if your memory update is rejected due to a conflict, redo it" to the system prompt. Self-hosted sandboxes on Claude Managed Agents. Will that work?

Answer: The agent has nothing to react to. When a memory changed both in a `read_write` store and in the sandbox since the previous sync, and the store holds a changed version, the worker keeps the store's version and discards the agent's edit or deletion. The original tool call had already succeeded, and nothing tells the agent afterward. The one trace is a warning in the log of the worker, the process on your host that syncs the store, so that log is what to watch. Memory stores in self-hosted sandboxes are in beta.